**Did prompt cleanup actually make that Claude agent more expensive?**

*A colleague told me about a measured case where removing ritual instructions from a Claude agent's prompt raised costs. So cleanup backfires?*

That overstates the result. In that eval-driven cost search, two cleaned-prompt configurations were run, and both landed above the ceilings of the 80% cost intervals registered in advance. Later, the incumbent, meaning the configuration already in use, was measured across runs with identical settings. Both cleanup results fell inside that cost spread. "It cost more" is therefore within noise and cannot be claimed. The solid finding is narrower: the cleanup missed its pre-registered cost interval entirely, so the predicted saving did not appear. The case shows a cleanup that failed to save money, which is different from one proven to add cost.